Mei is building a reporting feature and has outgrown toy examples. She wants to see how the instructions behind a real, shipping document feature are put together, ideally the ones that let Claude create and edit files.

Those are published in the anthropics/skills repository on GitHub. It includes the document creation and editing skills that power Claude's document capabilities under the hood. A skill is a folder of instructions, scripts and resources that Claude loads dynamically. The document skills sit in four subfolders:

```
skills/docx
skills/pdf
skills/pptx
skills/xlsx
```

The repository's README says these are also open source (Apache 2.0). It explains that Anthropic wanted to share them with developers as a reference for more complex skills that are actively used in a production AI application. Mei can open the subfolder for the file type she cares about and study how it is organized.